A script that parses Claude Tag domain entry changes from the Activity Feed can read the same field names when the rule belongs to a Bundle credential. In both cases the event has `hosts`, `ports` and `methods`, the flags `hosts_truncated` and `ports_truncated`, plus `path_pattern_count` and `action`. The feed treats a domain entry, and the hosts and paths that get a credential, as proxy rules, recorded by `ccr_agent_proxy_rule_created` and `ccr_agent_proxy_rule_updated`. Only Claude Enterprise organizations can use the Claude Tag API during its beta.